Checking `stop_reason`, the field that explains why Claude stopped generating, should be a habit in all code that handles Claude Messages API responses. In Python, a `match` statement routes five values to your own handler functions. The default branch covers `end_turn` and anything else by returning the first text block or an empty string. Add a `schema_enforcement_failed` case if you use structured outputs or strict tools.

```python
def handle_response(response):
    match response.stop_reason:
        case "tool_use":
            return handle_tool_use(response)
        case "max_tokens":
            return handle_truncation(response)
        case "model_context_window_exceeded":
            return handle_context_limit(response)
        case "pause_turn":
            return handle_pause(response)
        case "refusal":
            return handle_refusal(response)
        case _:
            return next(
                (block.text for block in response.content if block.type == "text"),
                "",
            )
```